Medical necessity is evaluated last when Anthropic's Prior Authorization Review Skill works through a request. Before it come a check that the provider is verified and then a check that the CPT/HCPCS codes (procedures and services) and ICD-10 codes (diagnoses) are valid. Claude is instructed to keep to this fixed three-step order with the words "Follow this order". The instruction is in the skill's `references/rubric.md` file, under the heading "How to Apply These Rules", in the anthropics/healthcare repository on GitHub.